Grace maintains the firewall at a manufacturing plant where outbound traffic is blocked by default. Developers are about to sign in to the company organization from Claude Code, and she needs the host list first.

When a Claude Desktop third-party (3P) organization manages Claude Code from the Enterprise Admin Console, the terminal and the browser have separate requirements. The developer's terminal must reach these hosts, plus the organization's OpenTelemetry collector if one is set:

```
api.anthropic.com
platform.claude.com
```

The developer's browser must reach:

```
claude.com
claude.ai
assets-proxy.anthropic.com
platform.claude.com
captcha.claudeusercontent.com
hcaptcha.com
*.hcaptcha.com
challenges.cloudflare.com
```

If the organization uses single sign-on, the browser also needs:

```
api.workos.com
auth.workos.com
sso.claude.com
```

`platform.claude.com` appears in both the terminal and browser lists, so Grace has to allow it for both. Model requests go from the terminal to the provider or gateway on the console's **Connection** page.